A build log for an accounting team's invoice plugin shows one upload call that ended in `429`, yet the plugin has a new version. The developer had assumed a rate-limit error means nothing was saved.

That is true of a single request to the Plugins API on Claude Platform, but one call is not always one request. The Anthropic SDK and the `ant` CLI resend failed requests by default. A call can send the upload up to three times, and the calling code sees only the last response. An earlier attempt might have stored the files even though the final status means nothing was stored.

When the last response is a `429`, or a `409` with no `error_code`, find out whether the upload was stored before sending it again. After Create a version, that means listing the plugin's versions and looking for your own among those newer than the `latest_version_id` recorded beforehand.